A junior developer at a logistics startup, Kwame, had two identifiers in his logs, one beginning with `mem_` and one beginning with `memstore_`, and could not tell which belonged where in the URL he was building to read a saved note.

For the Claude API's beta Retrieve a Memory endpoint, the prefixes settle the question. The URL has two path parameters, both strings. The first, `memory_store_id`, identifies the memory store that holds the memory and has the form `memstore_...`. The second, `memory_id`, identifies the memory being fetched and has the form `mem_...`.

```
GET /v1/memory_stores/{memory_store_id}/memories/{memory_id}
```

So Kwame places the `memstore_...` value right after `/memory_stores/` and the `mem_...` value right after `/memories/`. The container comes first in the path, and the individual document comes last.